**I supervise a clinic and am evaluating Anthropic's legal-clinic plugin. My understanding is that the `status` skill only drafts a court report and never submits it. Correct?**

That is correct. The `status` skill, in the legal-clinic plugin of the claude-for-legal GitHub repository, states that it does not file anything with a court. The work is split into three steps: the skill drafts the document, the professor reviews it, and filing then follows the clinic's own procedure. A student who runs `/legal-clinic:status court` gets a formal status report in draft form, under a banner that reads "Court filings ALWAYS require professor review before filing".